Claude Mythos 5.1 shares its system card with Claude Fable 5.1. Anthropic publishes the joint card at https://www.anthropic.com/claude-fable-5-1-mythos-5-1-system-card, and the address names both models. The pair has more in common than the card: Claude Mythos 5.1 offers the same capabilities, specifications and pricing as Claude Fable 5.1. Access is what separates them, since Claude Mythos 5.1 is offered only to organizations verified through Anthropic's verification programs, such as the Cyber Verification Program.